If default settings are acceptable for removing a Claude agent's oldest tool results, two arguments added to `client.beta.messages.create(...)` in the Python SDK are enough. One names the beta; the other lists a single edit with no options besides its type:

```python
betas=["context-management-2025-06-27"],
context_management={"edits": [{"type": "clear_tool_uses_20250919"}]},
```

That type selects tool result clearing, one of the strategies in the Claude API's context editing beta. Any option omitted from the edit takes its default value.